Remote Control, the Claude Code feature for continuing a local session from another device, has a one-time confirmation. Until you accept it, `claude remote-control` explains what it does and asks `Enable Remote Control? (y/n)`; answering `y` accepts and starts the server. Inside a CLI session, the `/remote-control` command shows a dialog instead, where **Enable Remote Control** accepts and connects. If you decline the prompt, Claude Code exits without starting the server. Choosing **Never mind** or pressing Esc in the dialog leaves the session unconnected. Either way, the question returns the next time you run the command.